Engineering, product, and design teams that want to plan and build software together are the audience for one of the products in the agents and products area of the Claude Marketplace. That product is Linear. The Marketplace marks it as a "Product development system" that is "Powered by Claude," and the line introducing it reads "The product development system for teams and agents."